# Worked Example: Logging Sent Team Chat Messages with Zoom Rivet

A developer wants to see the payload that arrives when a Zoom Team Chat message is sent. She follows the Rivet getting-started pattern from the Zoom plugin in Anthropic's knowledge-work-plugins repository, and she has already constructed a `TeamChatClient`, the Rivet client for Team Chat, under the name `teamchatClient`.

**Choosing the port.** Her constructor keeps the pattern's port line unchanged:

```javascript
port: Number(process.env.RIVET_PORT || 8080),
```

She has not defined `RIVET_PORT`, so the client listens on 8080. Defining that variable would change the port without any edit to the code.

**Subscribing to the event.** Rivet's `TeamChatClient` takes webhook subscriptions through `webEventConsumer.event(name, handler)`, where the first argument is the event name and the second is the function to run. She passes `"chat_message.sent"` and a handler that destructures `payload` from its argument and prints it.

```javascript
teamchatClient.webEventConsumer.event("chat_message.sent", ({ payload }) => {
  console.log("event", payload);
});
```

**Starting the server.** Following the order in the pattern, she places the start call below the handler registration, then logs the address that the server object reports.

```javascript
const server = await teamchatClient.start();
console.log("rivet server", server.address());
```

**Wiring the Marketplace side.** Code alone does not complete the setup. Among the pattern's required Marketplace wiring is the endpoint URL on the event subscription, and that URL has to end with the `/zoom/events` suffix. She adds her endpoint URL to the Zoom event subscription with the suffix attached.